Text deltas, tool use deltas and extended thinking deltas can all appear in a streamed response from the Claude Messages API. A delta is an incremental piece of the response, delivered with server-sent events. Streaming is therefore not confined to the written answer: tool use and extended thinking are streamed in pieces too, alongside the text.